`prompts/list` is a Model Context Protocol (MCP) method gated behind the server's `prompts` capability. Under specification version 2026-07-28, a client that calls it on a server that did not advertise `prompts` receives `MethodNotFoundError`, whose code is -32601. The error object can explain the cause in its optional `data` field:

```json
{
  "code": -32601,
  "message": "Prompts not supported",
  "data": {
    "reason": "Server does not support the prompts capability"
  }
}
```